Spans that a Claude API workspace produces while a telemetry destination is switched off never reach that destination; there is no later catch-up delivery. To learn why a destination in this beta OpenTelemetry export feature stopped receiving data, look for one of four read-only reasons: `caller` (an update disabled it), `sustained_failure`, `invalid_address` or `redirect`. The reason appears in the destination's `state` field when that field is `disabled` instead of `enabled`.